Some settings that work on normal turns aren't accepted on a summarization call: stop sequences, an output format, and a tool choice of type `any` or `tool`. During on-demand compaction (beta `compact-2026-09-04`), the Claude SDK tool runner drops `stop_sequences`, `output_config.format` and such a `tool_choice` for that one request and restores them afterward; a 400 traced to them calls for the latest SDK release. One more field is left out as well, and a compaction edit inside it prevents the runner from compacting, so each runner should stick to a single compaction kind. That field is `context_management`.